**Keeping the whole 1M window in gateway sessions**

*Our developers' sessions compact around 400K tokens even though the model has 1M. As the gateway admin, where do I change that?*

Put your organization's `modelSettings` entries in the `cli` block of the Claude apps gateway managed policy, the block that carries Claude Code settings to matching developers. If your policies use the recommended `code` key, put them in the `code` block.

The 400K figure is the default. Claude Code terminal sessions signed in through `/login` use the 1M context window for Opus 4.7 and later, Sonnet 5 and later, Haiku 5.5, and the Fable models, and they compact near the auto-compact window tuned for the model. The `modelSettings` entries are how you keep the full window in these sessions.